Tired of typing a long product name, a backend developer contributing to anthropics/claude-quickstarts shortens Claude Managed Agents to three letters in his new file's name, his log lines and a few comments. Before opening a pull request he wonders whether the shortcut is acceptable.

It is not. The repository's CLAUDE.md development guide says never to use the "CMA" acronym, and the convention holds for every quickstart. In prose and comments, he writes "Managed Agents" or "Claude Managed Agents". In identifiers, file names and log prefixes, he spells the name out too. So his file `cma.ts` should be renamed `managed-agents.ts`, and a log prefix written as `[cma]` becomes `[managed-agent]`. Any comment that used the abbreviation gets one of the two full forms.